Cost and response time both grow when a task is answered by several model calls instead of one. To estimate them for a system where a planning LLM hands subtasks to worker LLMs, count the workers and add one for the planner, so five workers mean six calls in total. The Claude Cookbook states this as N+1 LLM calls (1 orchestrator plus N workers) in its December 19, 2024 recipe on the orchestrator-workers pattern.